**Three credentials, three ways to cut them off: MCP tunnels in Claude Enterprise**

How an Owner (Owner or Primary Owner) shuts out a leaked credential depends on which credential it is. This comparison covers research preview tunnels whose page in claude.ai says "Use connect tokens for this tunnel" or shows a **Beta token**.

| Credential | Owner's action | Consequence |
|---|---|---|
| Connect token | **Revoke** under **Connect tokens** | No new connections; open ones take time to end |
| Beta token | Rotate, and contact the Anthropic account team | Tunnel clients that use it disconnect |
| Tunnels API key | Revoke each active key with **Manage keys** under **Tunnels API** on the **Tunnels** page | Further cases follow |

**Connect tokens** lose the ability to connect once revoked. Their existing connections end within about 5 minutes, or within 1 hour if Anthropic's token check is having an outage.

**Beta tokens** are rotated because they have no **Revoke** option.

**Tunnels API keys** are revoked in more situations than a key leak. An exposed cluster, host or Owner's account also starts with revoking each active key. After that the applicable cases run in a fixed order, with the cluster, host or Owner's account case ahead of the key case.

The key case reaches across tunnels. Each tunnel's Beta token counts as exposed, so each is rotated, its clients disconnect, and the Owner contacts the account team. A tunnel marked "This is a beta tunnel" takes the beta tunnel steps, and those archive it permanently. Finally, each tunnel is checked.